Every car dealership using a follow-up-message writer now has its own profile record on Claude Platform, and the developer who created them figures that each dealership can be promised no-retention handling.

The profiles are a prerequisite, not a qualification. To offer zero data retention (ZDR) to end customers, a company sends a user profile ID on requests for the customers it offers ZDR to. Getting there means creating user profiles, attributing requests to them, and then checking the traffic. On a cloud platform, the company also checks what to link first.

Eligibility is a separate matter. On the models that the company's ZDR terms cover, ZDR may be offered only to eligible business customers, and not all end customers are eligible. A dealership with a user profile, and with its ID on every request, still needs its own eligibility check.